`input_type` is the argument of Voyage AI's `embed()` function that marks a text as a document or a query. In the Claude Cookbooks retrieval example it is `"document"` for the corpus and `"query"` for the search query. Here `documents` is a list of strings and `query` is a single string:

```python
import voyageai

vo = voyageai.Client()

doc_embds = vo.embed(
    documents, model="voyage-2", input_type="document"
).embeddings

query_embd = vo.embed(
    [query], model="voyage-2", input_type="query"
).embeddings[0]
```